**Q: My team uses Claude Code daily and runs a few jobs on Claude Managed Agents. Someone warned us about new 400 errors with Claude Fable 5.2 thinking blocks. Are we exposed?**

Not through those products. The warning refers to the prefix check on Claude Fable 5.2 and Claude Mythos 5.2, which returns a 400 error when the `system` prompt, the `tools`, or an earlier message changed after the model produced a thinking block.

The check changes nothing for you when one of these builds your requests: Claude Code, claude.ai, Claude Managed Agents, or the Claude Agent SDK. It becomes a concern where your own code assembles the requests and edits the prompt, tools, or history during a conversation.